**Claude Code tells me `Fast mode has been disabled by your organization`, but my admin insists it's turned on. Who's wrong? I authenticate to our LLM gateway with `ANTHROPIC_AUTH_TOKEN`.**

Your admin can be entirely right. The check Claude Code uses to learn whether fast mode is available needs either a claude.ai login or an API key. `ANTHROPIC_AUTH_TOKEN` is a bearer token, and when it's the session's only credential, Claude Code doesn't send the check at all. It treats fast mode as disabled, and `/fast` shows that message even in an organization that has the feature enabled.

To get past it, set:

```bash
export CLAUDE_CODE_SKIP_FAST_MODE_ORG_CHECK=1
```